"The AI-native SDLC playbook" is a course on Claude Academy. SDLC stands for software development lifecycle, and the course shows how to bring Claude into each stage of that lifecycle within an organization. Its stated aim is that reviews and approvals can keep up with AI-written code, so it looks beyond the writing of code to the processes that surround it.